**Uploads succeed, but cleanup is still stopped**

Amara, a data analyst, has Claude Code send nightly report files to her team's storage bucket, and the uploads run smoothly. When she asks Claude to tidy up and it tries to wipe most of the bucket, the action is blocked, although the bucket is marked as trusted.

Both results are expected in auto mode, the Claude Code permission mode in which a classifier model reviews actions instead of the user. By default, the classifier allows sending data to the trusted domains, buckets, and services listed in the `autoMode.environment` setting, which explains the uploads.

That allowance covers data flow only. It does not extend to destructive operations or credential operations on the same infrastructure. Mass deletion on cloud storage is among the actions that the classifier blocks by default, so listing Amara's bucket as trusted lets reports in without permitting the wipe.